One legal document can be summarized in many valid ways, so a request that gives no clear direction leaves a model with a hard choice about what to keep. For a sublease agreement, for example, the developer may care about rent, responsibilities, and notice requirements. The best results from Claude come from deciding such points first, which is why determining the details to extract precedes building a legal summarization workflow.